# Decision guide: which MCP sampling fields can a server rely on?

A Model Context Protocol (MCP) server that uses Sampling sends its model request through the client, and the client has wide latitude over what it honors. Sampling has been deprecated since protocol version `2026-07-28`; new implementations SHOULD NOT adopt it, and existing ones SHOULD move to direct LLM provider APIs. Maintainers of existing servers can sort the request fields by how firm they are.

**To cap output length, use `maxTokens`.** It sets the maximum number of tokens to generate, it is required, and the client MUST respect it.

**To set the model's instructions, use `systemPrompt`, with caution.** The field is optional, and the client MAY change or drop it without notifying the server.

**To tune generation, use `temperature`, `stopSequences` or `metadata`, but expect no guarantee.** Higher `temperature` produces more randomness and lower values produce more stable output, with a valid range that depends on the model provider. `stopSequences` is an array of sequences that stop generation, and `metadata` carries extra provider-specific parameters. The client MAY modify or ignore all three, for instance when its model lacks support for them.

**To request attached context, use `includeContext`.** The client MAY alter or disregard it silently. A client might do so after determining that compliance would require sharing sensitive information with the server. Its values `"thisServer"` and `"allServers"` are themselves deprecated, which leaves `"none"` as the one value that is not.

**To steer model choice, use `hints`.** They match model names as substrings and are read in order of preference, yet they remain suggestions, since the client picks the model.

Among these fields, only `maxTokens` binds the client.